**Why does our runbook for the Claude Enterprise MCP tunnel list two files for the Compose hosts but only one edit for the cluster?**

The runbook is right, because the place to declare a route (the name-to-server mapping) depends on the deployment. Docker Compose needs the route under `routes` in `config/mcp-proxy.yaml` and its name under `servers` in `config/tunnel-client.yaml`:

```yaml
# config/mcp-proxy.yaml
routes:
  docs: http://docs-mcp.example.corp:8080
```

```yaml
# config/tunnel-client.yaml
servers:
  - name: docs
```

With Helm, Argo CD, or `kubectl apply`, the route goes under `gateway.config.routes` in your chart values:

```yaml
gateway:
  config:
    routes:
      docs: http://docs-mcp.example.corp:8080
```

In either case, apply the change to the running tunnel stack afterward.